**Q: I saw $50K and $500K limits in escalation-flagger. Those are fixed thresholds built into the skill, I assume?**

They aren't. Those figures come from a sample that shows the structure the escalation-flagger skill (commercial-legal plugin, anthropics/claude-for-legal) expects an escalation matrix to have:

| Can approve | Threshold | Escalates to | Via |
|---|---|---|---|
| Paralegal | Standard terms, <$50K | Counsel | Slack |
| Counsel | Non-standard but within fallbacks, <$500K | GC | Slack or email |
| GC | Everything else | CFO/Board | Meeting |

The four columns record who can approve, the threshold, whom it escalates to and the channel. Your real thresholds are read from `## Escalation` in your team's practice profile, `~/.claude/plugins/config/claude-for-legal/commercial-legal/CLAUDE.md`.